Claude Science can run code on a member's own computer, inside the virtual machine of the Claude desktop app, and an organization setting lets members use it this way. When that setting changes, the Claude Compliance API records the event. Calling `GET /v1/compliance/activities` returns a `ClaudeOrganizationSettingsUpdated` activity, and the matching item in its `updates` list is typed `claude_science_local_execution_enabled`.